Every page that Diego's fact-finding agent opens lands whole in the conversation. On hard questions the context fills up, so he has started capping the agent at ten pages, and the answers are thinner for it.

Programmatic tool calling addresses this. In the Claude Cookbook's agentic search loop (Python SDK, Messages API, `claude-sonnet-5-5`), the `web_search` and `web_fetch` tools are called from code execution: Claude writes search code and runs it in a sandbox. As a result, 50+ page fetches don't flood the context window.

Diego needs `anthropic >= 0.111.0` and an API key with access to the `web_search`, `web_fetch` and `code_execution` server tools. Server-tool rate limits are separate from model token limits, and exhausting them raises no API error. Instead, `too_many_requests` appears as a tool-result error inside the response, and the client-side fix is lower concurrency.